Claude Opus 5.5 costs less per solved task than Claude Fable 5.2 at a similar pass rate on one coding set Anthropic measured: the 463 problems of its SWE-bench Pro subset whose reference solutions also pass with no network access. At its default effort, `medium`, Opus 5.5 solved 93.1% for $0.22 USD per solved task. Raising effort to `high` lifted that to 95.5% for $0.30 USD. Fable 5.2 at `low` effort solved 94.6% for $0.39 USD. Scores on this subset are not comparable to the public leaderboard.